**The 30-day rule for organization commands in Claude Code**

When another organization's commands ran in a user account during the past 30 days, Claude Code in the terminal won't accept a different organization's Enterprise Admin Console commands, such as its hooks or status line, in that account. This limit holds on computers without managed settings and on computers whose managed settings don't name the organization for login. Setting `allowedAdminConsoleOrgUUIDs` has no influence on it. The managed setting that makes the computer accept an organization's commands is `forceLoginOrgUUID`, once it names that organization.